Losing another account's earlier reasoning because that account fell out of good standing is possible on a defined set of Claude models. In such a case the Claude API can remove the thinking block, the request still succeeds, and the reply is made without the block's content. The set spans three Opus versions, two Sonnet versions, one Haiku version, and two families: Claude Opus 5, 5.5, and 5.6, Claude Sonnet 5.5 and 5.6, Claude Haiku 5.5, and the Claude Fable and Claude Mythos models.